**How do I keep Security posture rules from breaking as fields gain values?**

*Our SIEM parser discards Compliance API Activity Feed events with enum values it doesn't recognize, and we flag automatic changes by `actor.service`. Anything wrong with that?*

Both habits are risky, since new values can appear in the fields of Security posture activities. To recognize automatic changes, look at `actor.type`, as in `actor.type != "system_actor"`, and don't depend on the value of `actor.service`.

Also keep activities whose `control`, `action`, or `status` value your rules don't list. A new `action` value can record an acceptance of risk, so discarding unfamiliar values could hide the very decision that an accepted-risk rule is meant to surface.